**Q: New to MCP here. How do I tell people what a prompt's argument is for, and how do I mark one as mandatory?**

Two optional fields on `PromptArgument` cover this in the Model Context Protocol 2026-07-28 schema. A `PromptArgument` describes one argument that a prompt can accept. Its `description` is a string holding a human-readable explanation of the argument, and `required` is a boolean that states whether the argument must be provided.

```json
{
  "name": "code",
  "description": "The code to review",
  "required": true
}
```

Here the argument `code` is explained as the code to review and is marked as one that has to be supplied. Don't be misled by the field's name: `required` is itself optional in the object, as is `description`. Only `name` must always appear.